**I pass several custom stop strings to the beta Claude Messages API. How can I tell which one ended the response?**

Look at two fields of the response. When the model generates one of the strings in your request's `stop_sequences`, `stop_reason` is `"stop_sequence"`. The separate `stop_sequence` field is then a non-null string that names the one that was generated. Suppose `"END"` was among your sequences and was the one produced. The response would include:

```json
{
  "stop_reason": "stop_sequence",
  "stop_sequence": "END"
}
```

The names are close, so take care: `stop_sequences` (plural) is what you send, and `stop_sequence` (singular) is what comes back. The response field is typed as a string or null, so check for null before using it.